# Reading usage numbers collected through Inference hooks

An AI security server does not have to block anything. With Inference hooks, a Claude Enterprise organization can use that server (the HTTPS endpoint Anthropic calls for each governed request) purely as an observer by answering every request the same way:

```json
{"action": "allow"}
```

Two uses rest on this. Real-time transcript archival stores each transcript on arrival and always allows, as a push-based alternative to polling the Compliance API. Prompt telemetry measures how the organization uses Claude at the moment of use. The same server could also act as a policy engine, enforcing rules such as model allowlists, project-scoped restrictions or working-hours controls before inference.

Counts built this way have known gaps.

**Tool counts from `tool_call` events can run low.** With **Validate tool calls** on, these events might leave out calls to some of claude.ai's own tools, such as tools that:

- list, search for, or suggest connectors, plugins, or skills
- suggest starting research or turning on web search
- search for other tools
- switch to a larger model
- end the chat
- give Claude the user's local time
- read the user's own past chats and saved memory

The calls and their results remain in the conversation, so they show up in that conversation's next `prompt` event. If no further prompt follows, there is no such event to carry them.

**Some model calls never arrive.** Claude Approvals (beta), Claude Security scans (beta), Code Review (research preview) and smart reports are run by Anthropic and make model calls of their own. These aren't governed requests and aren't sent to the endpoint. The organization sees their results but not their transcripts.